**How Anthropic labels traffic direction**

"Outbound" and "inbound," as applied to Anthropic's IP addresses, describe traffic as Anthropic sees it. Outbound addresses are the sources Anthropic uses when it connects to a customer's system, an MCP server being one example. Inbound addresses are the destinations a customer's network connects to when it uses the Claude API, Claude Console or claude.ai. Both sets are fixed and don't change without notice. They are not exhaustive, however, because some traffic uses other addresses.